When an organization on Claude Platform starts using a customer-managed key on Anthropic-managed storage, or disables Anthropic Human Review on that storage, the change can have a further effect: it can turn on Access Transparency. Each of the two actions can do so by itself. They make up Enterprise Data Controls, which comes with accepting the same terms that grant the beta Enterprise Frontier Safeguards (EFS) offering.